At a logistics company, model traffic from Claude Desktop on third-party (3P) goes to Amazon Bedrock. Network engineer Aisha would like to take `api.anthropic.com` off her firewall allowlist, but she wants devices to keep receiving new app versions.

The `updateViaUpdatesHost` setting fits this goal. When it is `true`, Claude Desktop on 3P reads the update feed from `releases.claude.com` instead of `api.anthropic.com`, so updates stop depending on `api.anthropic.com`. Aisha sets it to `true` and allows `releases.claude.com` on the perimeter firewall.

She keeps `downloads.claude.ai` allowed, because update binaries still come from there. The setting concerns updates only. Other connections can still use `api.anthropic.com`, such as Claude Code usage telemetry while `disableNonessentialTelemetry` is `false`, or the Web Fetch domain check in Code sessions, so she checks those before removing the host.